`response.content` in the Anthropic Python SDK holds the content blocks of a Claude Messages API reply, and each block has a `type`. Blocks whose `type` is `"text"` expose their words through `block.text`. Filtering on that type and joining the pieces yields the reply as one plain string:

```python
response = client.messages.create(
    model="claude-sonnet-5-5", max_tokens=8192, messages=messages
)
text = "".join(block.text for block in response.content if block.type == "text")
```

In this snippet `client` is an `Anthropic()` instance and `messages` is the conversation being sent.